# What goes out and what comes back: `anthropic_beta_tunnel_certificate`

The `anthropic_beta_tunnel_certificate` data source belongs to the Anthropic Terraform provider (`anthropics/anthropic`, public beta) and reads a CA certificate attached to a tunnel. Its behavior divides into the request side and the read-only values it returns.

**The request side**

Credentials and organizations work as they do for `anthropic_beta_tunnel`: the API accepts the same ones for the certificate data source. The `anthropic-beta` header can be filled from three places:

| Origin | Values |
|---|---|
| The data source itself | `mcp-tunnels-2026-06-22`, always sent |
| The provider | Its own `betas` |
| The data source's optional `betas` argument (List of String) | Any additional values you list |

The `betas` argument adds to the other two, so setting it does not remove `mcp-tunnels-2026-06-22` or the provider's values.

**The returned side**

All five read-only attributes are of type String. Three of them are timestamps: `archived_at`, `created_at` and `expires_at`. The other two describe which certificate was read, in different ways:

| Attribute | What it holds |
|---|---|
| `id` | The certificate's ID, in the form `tcrt_...` |
| `fingerprint` | The SHA-256 fingerprint of the certificate's DER encoding, in lowercase hex |

The `fingerprint` value is computed over the DER encoding of the certificate. Any fingerprint compared with it needs to be SHA-256 over that same encoding and written in lowercase hexadecimal.